**The advice event in my logs contains just `[{"type": "redacted"}]`. Did my agent receive an empty message?**

No, the agent got the full advice. Claude Managed Agents (beta) has redacted advisors: when the primary thread consults one, the agent reads the guidance server-side, and the client sees only `[{"type": "redacted"}]` as the message content. The placeholder in your logs is therefore the expected output of a successful consultation, not a failure or a blank reply. You will meet it often, because the default advisor choice, Claude Opus 5.6 (`claude-opus-5-6`), is a redacted advisor. Whether advice is readable by the client is the advisor model's policy, and the redacted form appears on every client surface.